**How to fetch a plugin's newest version with curl**

These steps use the Get Plugin Version endpoint of the Claude Plugins API, which returns either a version named by its ID or the newest version of a Plugin. The Plugins API works only for Claude Enterprise organizations; it is unavailable to Claude Platform (Claude Console) organizations and to organizations with HIPAA readiness enabled.

1. Set `PLUGIN_ID` to the Plugin's ID, the value prefixed `plugin_`.
2. Set `VERSION` to `latest` for the newest version. To pin a particular version instead, use its Plugin Version ID, the value prefixed `pluginver_`.
3. Put a key that the endpoint accepts, such as an Admin API key with the `read:plugins` scope, in `ANTHROPIC_API_KEY`.
4. Send the request.

```bash
PLUGIN_ID=plugin_01JyHfbRkZvD1gW7oTqXc3Ne
VERSION=latest

curl https://api.anthropic.com/v1/organizations/plugins/$PLUGIN_ID/versions/$VERSION \
    -H 'anthropic-version: 2026-10-21' \
    -H "Authorization: Bearer $ANTHROPIC_API_KEY"
```

This command has no beta header, so the `anthropic-version` line has to stay. The endpoint accepts `anthropic-beta: ce-plugins-2026-09-01` without requiring it, and any request that leaves that header out must send `anthropic-version`.

Before putting the command in a loop, account for the rate limit of 300 requests per minute. It is counted for the organization the key was created in, or for the parent organization when the key has no organization of its own. All Plugins API `GET` requests and validation requests draw on that same allowance, so other jobs calling them for that organization reduce what is left for this one.